**Q: When the Cookbook's text-to-SQL loop retries, it just resends the same prompt and hopes for better luck, right?**

No, retries use a different prompt. In the Claude Cookbook's Text to SQL guide (Python, September 23, 2024), `generate_prompt_with_self_improvement(query, max_attempts=3)` uses the Retrieval Augmented Generation (RAG) prompt, built from retrieved schema columns, on the first attempt only. Later attempts send Claude the error message (`feedback`) and the failed SQL (`sql`):

```python
if attempt == 0:
    prompt = generate_prompt_with_rag(query)
else:
    prompt = f"""
    The previous SQL query resulted in this error: {feedback}
    Analyze the error and provide an improved SQL query.
    Original query: {sql}
    Explain your changes in <thought_process> tags and provide the corrected SQL in <sql> tags.
    """
```

The line labeled "Original query" carries the SQL that failed, not the user's natural-language question.